A fresh download of memory stores partway through a conversation is expected in self-hosted Claude Managed Agents (beta). It happens when the worker finished with a session that sat idle too long, the session stayed open, and a new event got it claimed again, by that worker or a different one. Workers also finish when the session ends or when you stop its work item. The waiting period is the idle limit: 60 seconds by default, or 30 minutes for workers launched by the `cma-sandboxes` Helm chart, whose setting is `sandbox.idleTimeout`.